Samuel inherited a scheduled agent that compiles grant deadlines for a nonprofit. It stopped starting last week, and he has heard that a departing volunteer removed some things it relied on. Rather than checking each piece by hand, he can read the failed deployment runs in Claude Managed Agents (beta) through `GET /v1/deployment_runs` with `has_error=true`. The `error.type` of a run identifies what is gone.

Five types cover resources that no longer exist:

- `environment_not_found_error` for the deployment's environment.
- `vault_not_found_error` for a vault referenced by the deployment.
- `file_not_found_error` for a file resource referenced by the deployment.
- `skill_not_found_error` for a skill referenced by the deployment's agent.
- `session_resource_not_found_error` for a referenced resource whose kind was not reported.

Samuel finds `skill_not_found_error`, which directs him to the skills that the agent references. Each error also has a human-readable `message`.